Why would a Claude Fable 5.2 agent refuse to try a failed step again, or halt at its very first error? It may be honoring old text in its context. Memory can still hold a note like "never retry", and a validation step may still say "stop and review at the first error". Delete memory notes that have outlived their purpose, and drop or tighten stopping conditions that the workflow does not need. A developer-run confirmation should remain in front of any action that is risky or irreversible.